OpenArt supports company-wide rollout by letting an organization manage four things in one place: brand assets, SSO (single sign-on), admin controls and shared credits. Hands-on support from OpenArt's creative studio is available as well, and it is optional. The Claude Marketplace listing for this Claude-powered video agent platform groups these features under "Roll out across your company".